A log-analysis tool sends several helper agents through server logs. Each returns free-form paragraphs, and the developer has written brittle regular expressions to pull out the results. The helpers also need shell commands to search files on her machine.

Anthropic's orchestration mode example for the Claude API covers both needs with tools. In that pattern, a session switch makes the model hand substantive work to parallel subagents. Each subagent is given a `report_findings` tool, so its results arrive as structured JSON and not as prose. Following that design, she can read JSON and retire her text parsing.

For the shell, the example uses `bash_20250124`, the bash tool defined by Anthropic, and runs it locally. The Python version sets `BASH_TIMEOUT_SECONDS = 60`. Switching the mode on and off relies on mid-conversation system messages, so her model and platform have to support them.